You don't need a plugin to use skills or connectors in Claude, since both can exist separately from the role packages that plugins provide. When you want a particular skill on hand in all of your sessions, whether or not a plugin is involved, add it by itself. A skill added that way is called a standalone skill.